**Which Claude thinking example matches the problem?**

Anthropic publishes a set of thinking examples for Claude Platform. This guide maps four developer needs to the example or recipe that addresses each one.

*"My users should see something while Claude reasons."* Start with "Streaming thinking summaries". It displays a summary of the thinking while that summary is still arriving, and follows it with Claude's answer.

*"I am building an agent that has to reason as it uses tools."* Choose "Build an agent that thinks across tool calls". The project is a small inventory agent. It reasons in the gaps between its tool calls, and its reasoning carries over from one turn to the next.

*"My agent calls tool after tool and says nothing."* The match is "Reminding a quiet agent to send progress updates". The application keeps a count of the tool-calling steps that went by in silence, and asks Claude for an update through a turn-scoped system message, meaning a system message whose scope is a turn.

*"I cannot tell what goes over the wire when Claude uses a tool."* Read "Reading the requests of a Messages API tool loop". A tool loop is the exchange of requests and responses around Claude's tool use. The example takes one tool call and follows the two requests and two responses behind it, field by field.

The first and third examples both address what a waiting user sees, from different angles. One surfaces a summary of reasoning, and the other prompts Claude for a progress report during tool work.